**Q: New skill saved. How do I know it works?**

Test it by describing to Claude a task the skill should address. Then check two things. First, see whether Claude recognized the situation: open the steps Claude took and look for one that loads the skill. Second, see whether the result is the outcome you expected. For a Claude skill that analyzes customer feedback, you would ask for a feedback analysis, confirm the skill was loaded, and review the output.

If something is off, ask Claude to update the skill with the changes you want. Repeat the test-and-update cycle until the skill works effectively.